`add_results`, in Anthropic's Python async tool loop tutorial for the Claude Messages API, stores tool results in `messages`. It assumes that the last message holds only results, and rebuilds it when no response has followed:

```python
def add_results(results: list[ToolResultBlockParam]) -> None:
    if last_results:
        messages.pop()
    for result in results:
        last_results[result["tool_use_id"]] = result
    messages.append({"role": "user", "content": list(last_results.values())})
```

`last_results` maps call IDs to results that no stored response follows yet. The program sends just one message from the user. Accepting more means storing the user's text separately and having the helper build each `user` message, results first and text after.